An on-call engineer at a travel booking site built a chart of why Claude's replies end, grouped by the OpenTelemetry attribute `anthropic.message.stop_reason`. One service shows up blank. That service calls the Claude API through the OpenAI-compatible endpoint, `POST /v1/chat/completions`.

Those requests produce `anthropic.chat.completions.create` spans, which report the ending under another name. The attribute is `gen_ai.response.finish_reasons`, a `string[]` that holds the response's `finish_reason`, for example `["stop"]`. The span has it in place of both `anthropic.message.stop_reason` and the refusal category attribute `anthropic.message.stop_details.category`, so the chart should read `gen_ai.response.finish_reasons` for this service.

The service also logs the `x-request-id` response header on every call. To go from a log line to its trace, the engineer searches for that value in the span's `anthropic.request.id` attribute, which holds the same header value.